"Customers want better reporting," says the slide a solutions consultant brought to the roadmap meeting. The product manager asks how many customers, which ones, and what they actually said. He has no answer, and the theme is set aside.

When he has Claude Cowork cluster his call transcripts into themes, he can prevent this by asking for the evidence behind each finding. The line to include in the prompt is:

```
For each theme give me the count, the best one-line quote, and which accounts said it.
```

Those three items turn a theme into evidence. With the count and the list of accounts, product and marketing can size the theme, and the quote lets them hear it in the customer's own words.